Dana inherits an internal admin tool written in TypeScript, pinned to an SDK version from mid-November 2026. Her company works on Google Cloud, and the backlog holds two cards: one about the data settings that Google manages, and one about showing review cases on a dashboard. She finds nothing for either in the installed version.

Both arrived in version 1.14.0 (2026-11-24) of the Anthropic TypeScript SDK. That release added Google-managed data controls in two places: for Google Cloud projects and for user profiles. It also added support for compliance review cases, notices and items.

Dana raises the pinned version to 1.14.0 or later. The first card then uses the Google-managed data controls, on projects or on user profiles as needed, and the second uses the compliance review case, notice and item support.